Someone at a library-cataloguing startup hand-added an old signing key to the identity provider's published key list and left off its name. Nobody signs with that key, so the team assumes that it can't affect their Anthropic integration.

It affects everything. Claude Platform OAuth (beta, may change) verifies the client assertion, the JWT that the identity provider signs for the app, against that key list, called a JWKS. Every signing key in it needs a `kid` (key ID), and a single key without one makes the whole set unusable. The team should give the key a `kid` or remove it. Two more checks apply to each assertion. The `kid` in its header must name a key in the JWKS, and where that key declares an `alg`, the assertion must have been signed with that same algorithm.